**The input count looks far too small**

After turning on prompt caching for a contract-review tool, Noor sees her dashboard report a few dozen input tokens for requests that carry a long document. The dashboard reads only one field.

In the Claude Messages API, the total input tokens of a request are the sum of three fields in the response's `usage` object: `input_tokens`, `cache_creation_input_tokens` (tokens used to create the cache entry) and `cache_read_input_tokens` (tokens read from the cache).

```json
{"usage": {"input_tokens": 40, "cache_creation_input_tokens": 0, "cache_read_input_tokens": 12000}}
```

For this response the total is 40 + 0 + 12000 = 12040 input tokens. Noor should change the dashboard to add all three values instead of showing `input_tokens` alone. The two cache fields are each a number or null, so her sum has to handle a null without failing.